In the dcf-model skill, published in Anthropic's anthropics/financial-services GitHub repository, the center cell of a 5×5 sensitivity grid represents the base case of the discounted cash flow model. Its formula output must equal the model's actual implied share price from the valuation summary. The skill also prescribes formatting for this cell, a medium-blue fill of `#BDD7EE` and bold font, so that the base case is visually anchored within the table.